**Six controls over an agent's web fetching**

Six optional settings shape how a Managed Agents agent fetches URLs when it is defined with the Anthropic Terraform provider. Hosts are limited with `allowed_domains` or excluded with `blocked_domains`, though not both together. The amount of fetched text placed in context is capped by `max_content_tokens`, and the origins of fetchable URLs are chosen with `url_sources`. Availability and call approval come from `enabled` and `permission_policy`. All six are attributes of `tools.agent_toolset_20260401.configs.web_fetch` in the `anthropic_beta_agent` resource.

```terraform
tools = [{
  agent_toolset_20260401 = {
    configs = [{
      web_fetch = { enabled = true, blocked_domains = ["ads.example.com"] }
    }]
  }
}]
```